**We tried `ant beta:worker poll` on a spare VM against our self-hosted Claude Managed Agents server. Can the team's staging traffic share that one process?**

Don't let it. That single worker is meant for a local experiment and nothing else: it holds the environment key, runs every session's tools in one process, and doesn't clone a session's repositories.

When you run your own workers for anything beyond a local experiment, staging included, keep sessions apart. Start one container per session, for example from a spawn script, and run `ant beta:worker run` inside it. Give that container the work item's secret, a credential the server accepts for that one session only, in place of `ANTHROPIC_ENVIRONMENT_KEY`, which the server accepts for every session in the environment.